**Quieting mobile notifications and allowing Apple Events in Claude Code 2.1.181**

Mobile push notifications from Claude Code can be suppressed while the user is sitting at the machine. Version 2.1.181 made this possible through a marker file, whose location is given in the `CLAUDE_CLIENT_PRESENCE_FILE` environment variable. That release also addressed macOS users who want commands running in the sandbox to send Apple Events. They have to opt in, and the setting for doing so is `sandbox.allowAppleEvents`.